`Crop_Rotation Planner (2nd draft)` is what an agronomy app's developer typed as the label for a bundle of field-planning instructions meant for Claude. It reads well to a person but breaks the rules for that label.

The bundle is an Agent Skill, and the label is the `name` field in the YAML frontmatter (the metadata block) of its `SKILL.md` file. That required field is validated as follows:

- It is no longer than 64 characters.
- It contains only lowercase letters, numbers and hyphens.
- It has no XML tags.
- It has no reserved words.

The draft fails on its capitals, underscore, spaces and parentheses. Digits are acceptable, so either of these fits the character rules: `crop-rotation-planner` or `crop-rotation-planner-2`.

```yaml
name: crop-rotation-planner
```

Anything wordier about fields, seasons or crops belongs in the separate `description` field, which has room for up to 1,024 characters.